**Why answer lengths vary from one request to the next**

A developer may see a brief reply to a simple factual lookup and then a much longer reply to an open-ended analytical question, both from the same model. On Claude Sonnet 5 this variation is expected: the model calibrates length to task complexity instead of holding to one verbosity level. When an application needs a certain style or amount of output, adjusting the prompt may be necessary.